**Glossary: terms used when costing a Claude API request from its code**

**Prefix.** The system prompt and the tool schemas of a Claude API request. A cost profile records how large they are and whether the code interpolates anything dynamic into them, such as a timestamp or a request ID.

**Tool schema tokens.** The tokens spent describing tools to the model. The profile counts them and asks whether every request needs every tool it carries.

**Tool result accumulation.** The pile-up of bulky tool results as an agent loop runs more turns. The profile notes how many turns deep the loop goes and whether large results build up across them.

**`cache_control` breakpoint.** The prompt caching marker in request code. Finding one shows what the author intended, so the profile also reads the two fields below.

**`cache_read_input_tokens` and `cache_creation_input_tokens`.** Token counts for cache reads and cache writes. Together they show how prompt caching behaves in practice for the application.

**Output spend.** The cost of what the model produces. Two items size it from the code side: the `max_tokens` setting and the length of the visible responses.

**Price modifier.** A request parameter billed at a premium over the standard rate. `speed` and `inference_geo` are examples, and the rates are on Anthropic's Pricing page. Token counts alone do not reveal the premium.

**Billed refusal.** A response that ends in `stop_reason: "refusal"` and is still charged. Some refusals are billed, and token counts alone do not show this cost either. When a meaningful share of responses ends that way, the profile sizes it as a separate line item.